An internal IT helpdesk agent on the Claude API diagnoses printer problems using tools that read device status, the print queue and recent tickets. The developer recorded his own troubleshooting order as the reference: status first, queue second, tickets last. Runs that opened the queue first, found the stuck job and gave the right fix are all scored as failures.

His grader, the function that scores each output, is rewarding a particular route when it should reward the outcome. Requiring one exact tool-call sequence, one phrasing or one intermediate step fails a model that solved the task in a different valid way. A sound grader confirms two things: the answer is correct, and it is appropriately grounded. For the helpdesk, that means the stuck job is identified and the diagnosis rests on what the tools returned. The order of the calls stays open.